Requests to a documentation-writing agent work through a port-forward but break through the team's new ingress. Large request bodies are rejected, and slow Git operations are cut off partway.

Size and timeout limits on the proxy are the place to look. A load balancer or ingress in front of the self-hosted Claude Managed Agents server on Kubernetes, which terminates TLS for the `cma-server` Service, has to meet these numbers:

- **Body size:** Accept request bodies up to 32 MiB. If you use the Files API, uploads need higher limits.
- **Default read timeout:** 2 minutes.
- **Git read timeout:** 10 minutes, for paths matching the pattern below.

```
^/cma-[a-z]+/git/
```

The longer timeout applies to the paths that this pattern matches, while all other paths keep the 2-minute default.